A refusal fallback is an arrangement in which a second model serves a Claude API request after the first model declined it. The feature is opt-in. An application that has not turned it on gets the plain outcome: the refused request simply stops, and no other model takes it over. In the Anthropic C# SDK, opting in means either setting `Fallbacks` on the beta messages call, where the server-side beta is documented, or adding `BetaRefusalFallbackHandler` to the client's `Handlers` on other platforms.